Anthropic Interviewer, the research survey tool on Claude Free, Pro and Max, comes with a rule about combining responses with account data. For sessions completed in December 2025, if Anthropic analyzes responses in conjunction with identifiable account information, the analysis is done in an anonymized manner. Aggregation is one example of how this can be achieved, and Anthropic may also use a similar privacy-preserving technique. No single method is named as the only one.